**Worked example: reading a `cmek_preserve` event as a CMEK customer**

An organization uses the Claude API with a customer-managed encryption key (CMEK) and has Access Transparency enabled, so Anthropic's access to its covered content is recorded on the Compliance API Activity Feed. An engineer filters the feed for preservation events:

```bash
curl --fail-with-body -sS -G \
  "https://api.anthropic.com/v1/compliance/activities" \
  --data-urlencode "activity_types[]=cmek_preserve" \
  --data-urlencode "limit=50" \
  -H "x-api-key: $ANTHROPIC_COMPLIANCE_ACCESS_KEY" \
  -H "anthropic-version: 2026-10-21"
```

One returned activity includes these fields, with others omitted here:

```json
{
  "id": "activity_01AbCdEfGhJkMnPqRsTuVwXy",
  "type": "cmek_preserve",
  "created_at": "2026-07-02T09:41:53.204118Z",
  "accessed_at": "2026-07-02T09:41:50.118764Z",
  "resource_details": { "type": "message", "id": "msg_0ExampleExampleExample" },
  "accessor_department": "Safeguards",
  "reason_code": "policy_violation_investigation"
}
```

**What happened?** The `type` shows that Anthropic is keeping this message past the standard retention window. Such preservation is uncommon and is logged where the customer can see it. It can follow, for instance, a safety review confirming severely harmful content that an open investigation requires.

**When?** For this event type `accessed_at` gives the preservation time, 09:41:50 on July 2, 2026. Anthropic recorded the event about three seconds later.

**Why?** The reason code points to a Trust and Safety policy-violation investigation. Had the message been kept as evidence for a child safety (CSAE) report, the code would be `csae_report`.

**What about the key?** The preserved message has been re-encrypted outside the customer-managed key, so the investigation no longer depends on it. This event is the organization's evidence of that movement. The rest of its retained content is still protected under its own key.

The engineer needs no new parser, because the fields match those of `anthropic_access` events, which record human views.